**How to make a first call to the Zoom MCP server from the Zoom plugin for Claude**

These steps follow the quick start in the `zoom-mcp` skill of the partner-built Zoom plugin (repository anthropics/knowledge-work-plugins).

Before starting, settle the auth model. The skill documents a Zoom **General app** with **user-level OAuth** as the execution path for Zoom MCP tool use in this plugin, and it warns against relying on Server-to-Server OAuth as a supported MCP auth model here.

1. Export the user OAuth access token that the bundled connector expects:

```bash
export ZOOM_MCP_ACCESS_TOKEN="your_zoom_user_oauth_access_token"
```

2. Enable the plugin, or restart it, so that Claude restarts the bundled MCP server definition.

3. Check tool discovery. The client should be able to see `recordings_list`, `search_meetings`, `get_meeting_assets` and `get_recording_resource`. Where the client exposes raw protocol inspection, `tools/list` is the authoritative discovery source.

4. Run a first useful call, which asks for recordings within a date range:

```text
recordings_list
  userId: "me"
  from: "2026-03-01"
  to: "2026-03-06"
  page_size: 10
```

The main server offers two transports, the protocols a client uses to talk to it. Streamable HTTP, at `https://mcp-us.zoom.us/mcp/zoom/streamable`, is the recommended one. SSE, at `https://mcp-us.zoom.us/mcp/zoom/sse`, serves as the fallback.